Mailchimp is read-and-draft only in Anthropic's Small Business plugin. It has no send path there. Its campaign planner will refuse a request for a single campaign, since it produces multi-channel plans only. The plugin's growth-pulse skill adds one more limit: the audience list itself is to be treated as unavailable for export unless a call actually returns it.